**Writing a teardown script for an old Claude Tag Bundle. Can it loop over all the credentials and remove each one?**

It can remove all but the read-only ones. A credential whose `read_only` is `true`, such as one of a type that the Claude Tag API can't add, must be deleted in claude.ai. Delete any other credential by its ID. In Python:

```python
import anthropic

client = anthropic.Anthropic()

deleted = client.beta.organization.claude_tag.bundles.credentials.delete(
    "apc_01SvpyRQK3nN6eH9uhRA7n1q",
    bundle_id="capp_011CZkZjLP1cWxj5EtMmdgbq",
)
```

Have the script skip read-only entries and report them for someone to handle in claude.ai. The Enterprise Admin API key needs the `write:claude_tag` scope, and deletions can't be undone. The Claude Tag API is in beta and is available to Claude Enterprise organizations only.